**Which Claude surfaces create artifacts, as seen in analytics**

Artifacts are created in chat, Claude Code, Cowork, and Chat and Cowork unified, which is Cowork's features inside claude.ai chat. Organization analytics in the Claude API reflects this on the `/artifacts` endpoint, where the only `product` values that turn up are `chat`, `claude_code`, `cowork` and `chat_cowork_unified`. Anyone expecting an Office Agent line in that breakdown will not get one, because `office_agent` is absent from `/artifacts`.